**Why am I getting `file_not_downloadable`?**

*I assumed anything with a file ID in the Claude API could be fetched again. But my GET on `/v1/files/{file_id}/content` comes back 400 with `file_not_downloadable`. Did I format the request wrong?*

That code points at the file itself. The Download File endpoint answers with HTTP status 400 and `file_not_downloadable` (found in `error.details.error_code`) when the file has `downloadable: false`.

Having an ID doesn't make a file retrievable. In the Claude API, downloads are limited to files that a tool generated, for example files created by the code execution tool. If your file didn't come from a tool, this endpoint won't return its content.